**At what point in the sample Python async tool loop is it safe to decide that a progress update gets skipped?**

Make the decision only after `add_response` has run. The loop, based on the Claude tutorial "Build an async tool loop", tracks the results in the last message while no response from Claude follows it:

```python
last_results: dict[str, ToolResultBlockParam] = {}  # by tool_use id
```

While the loop holds a wait call, meaning it leaves Claude's `wait` call unanswered until a running call finishes or the time limit passes, the response hasn't been stored. `last_results` still contains the results from before that response, so a check made during the hold reads outdated state.

When you do skip a progress update (new output from a call still running), keep its output and send no request.